Fatima manages a remote QA group whose written updates arrive in every shape, and people often report being stuck without saying who could unstick them. She wants one consistent layout.

The `/standup` skill in Anthropic's Engineering plugin (knowledge-work-plugins repository) produces Markdown from this template:

```markdown
## Standup — [Date]

### Yesterday
- [Completed item with ticket reference if available]
- [Completed item]

### Today
- [Planned item with ticket reference]
- [Planned item]

### Blockers
- [Blocker with context and who can help]
```

The heading carries the date, and three sections follow. Yesterday lists completed items, with a ticket reference if one is available. Today lists planned items with ticket references. Blockers addresses Fatima's main complaint, because each entry has a place for the context and for who can help.